An estimator at a job shop worries that quotes will be built on the wrong number. His NetSuite has several fields that look like a cost, and one of them seems to match what customers pay.

The Claude for Manufacturing plugin settles this on the Cost fields line of the plant profile's ERP scope. The line names the field recorded for each cost meaning and carries notes on fields that shouldn't be relied on. The sample in the `onboarding` skill's `erp-scope.md` reads:

```markdown
- **Cost fields:** standard cost - not used (Standard Costing off) - average
  cost `averagecost` - last purchase `lastpurchaseprice` - purchase price
  `cost` (equals sell price on all 10 parts: not a cost basis)
```

In this example standard cost is unused because Standard Costing is off. The purchase price field `cost` is flagged "not a cost basis" because it equals the sell price on all the plant's parts, and quoting from a price gives zero margin.